Linear OAuth apps are workspace-admin-only, notes the setup guide for the Linear × Claude Managed Agents quickstart. They live at `linear.app/<your-workspace>/settings/api`, reached in the sidebar through Administration → API and then OAuth Applications. The guide suggests that anyone who isn't an admin of their company workspace create a free personal workspace for testing. When creating the app, the Developer URL field is required but cosmetic: it is a link shown on the consent screen, so any real `https://` URL is fine.